**Questions and answers about Claude Code hooks**

The answers below come from the hook-development skill in Anthropic's plugin-dev toolkit. Hooks are scripts or prompts that run in response to Claude Code events.

*Which event suits cleanup work?* SessionEnd, which executes when the session ends. Logging and state preservation are its other stated uses.

*How can important details be kept when context is compacted?* A PreCompact hook executes before context compaction and is used to add critical information to preserve.

*Can a hook respond to notifications?* Yes. The Notification event executes when Claude sends notifications, so a hook there can react to user notifications.

*What can a hook return?* All hooks share a standard JSON output:

```json
{
  "continue": true,
  "suppressOutput": false,
  "systemMessage": "Message for Claude"
}
```

*How does a hook halt processing?* It sets `continue` to false; the default is true.

*How is output kept out of the transcript?* The `suppressOutput` field hides it, and that field is false unless changed. A note meant for Claude goes in `systemMessage`.

*How does a bash command hook find the project and the plugin?* Environment variables provide both: `$CLAUDE_PROJECT_DIR` holds the project root path, and `$CLAUDE_PLUGIN_ROOT` holds the plugin directory for portable paths.

*Can a script tell whether it runs remotely?* `$CLAUDE_CODE_REMOTE` is set when running in a remote context.

*Can a SessionEnd or PreCompact hook persist environment variables through `$CLAUDE_ENV_FILE`?* No. That variable, where environment variables are persisted, is for SessionStart only.